**How to change an existing practice profile in the ip-legal plugin**

The ip-legal plugin from Anthropic's claude-for-legal repository stores its practice profile, a description of the user's IP practice, at this path:

```
~/.claude/plugins/config/claude-for-legal/ip-legal/CLAUDE.md
```

The cold-start-interview skill creates the file, but the interview is not meant to repeat in every session. The skill instructs Claude to look at the plugin config first, and if the config is already populated, the interview has nothing left to do. Later changes go through one of the routes below.

**1. Ask for the change in conversation.** The closing note that the skill delivers after setup says you can tell the plugin "update my playbook to prefer X" or "change my approval threshold to Y". The relevant skill then writes that change into the profile.

**2. Re-interview one part.** To revisit a single part of the profile without repeating the whole interview, run:

```
/cold-start-interview --redo <section>
```

**3. Re-interview everything.** Running `/ip-legal:cold-start-interview --redo` performs a full re-interview, and the skill shows a diff before it overwrites the file.

**4. Edit the file yourself.** The config can be opened and changed directly, which suits quick edits such as a new approver or a revised watch list.

When you open the file, expect readable text. The skill tells Claude not to write YAML in the practice profile, which is prose with occasional tables. YAML belongs to the separate portfolio register, `portfolio.yaml`, which sits in the same directory.